Worried about tuning to the very cases he scores on, the author of a Claude-powered tabletop-game dialogue generator plans to discard the transcripts of his held-out cases. If they don't exist, he reasons, nothing can learn from them.

An eval hill-climbing loop handles this without deleting anything. Cases are split into a train set, read while iterating, and a test set, whose change from the starting score is the real result. Every case in both sets gets a full transcript saved, one file per rep (repeat run), named `traces/<id>_rep<k>.json`. The separation happens at the next step: the analyzer that proposes each round's change is handed only the train traces. His test transcripts stay on disk and out of the analyzer's input.